**Matching the code style of terraform-provider-anthropic**

Contributors making changes to the Anthropic Terraform provider are asked to follow its code style guidelines, which come down to one tool: gofmt, the standard code formatter. To apply it in a checkout of the GitHub repository anthropics/terraform-provider-anthropic, a developer runs the repository's formatting script, which is named `scripts/format`:

```sh
$ scripts/format
```